An auction-house cataloging tool writes lot descriptions for many independent dealers. Its Python developer copied the documented install commands for the Bedrock SDK, calls Claude on Amazon Bedrock (`bedrock-runtime`), and wants each request tied to the dealer behind it.

A user profile ID does that: it identifies the end customer a request belongs to. Those install commands might have delivered an earlier SDK version, though, and an earlier version leaves the request unattributed unless you place `user_profile_id` in the body yourself. In Python, use `extra_body`:

```python
extra_body={"user_profile_id": "uprof_011CZkZCu8hGbp5mYRQgUmz9"}
```

Resist tidying up the rest of the body. The SDK works out the URL from the body's `model` and, when streaming, from `stream: true`, so both must stay as they are. Omit the ID for Claude Opus 4.1, where a request carrying it can fail with a `400`.